**Glossary: terms that decide how a plugin fix is delivered**

These terms belong to the Claude Platform Plugins API.

**Skill registration.** The server step that registers a version's skills with claude.ai and makes them usable by members. It is separate from storing the files.

**`registration_pending`.** The `error_code` of a `503` response that says the files were stored and registration did not finish. An upload to a pinned plugin never returns it.

**Served version.** The version that members get, named by `served_version_id`.

**Pinned plugin.** A plugin whose served version was chosen by setting `served_version_id`. Pinning is permanent. On such a plugin, an upload alone registers no skills, and neither does setting `served_version_id` to the version that is already served. Repairing an incomplete registration takes two actions in order: upload the files as a new version, then point `served_version_id` at that new version.

**`manual` marketplace.** A marketplace where new versions are stored by upload. The API can upload to an organization-owned plugin there, and members can lose that plugin after the upload if it is not pinned. For a member-owned plugin, the owner stores new versions in claude.ai, and the API cannot upload.

**Marketplace synchronized from Git.** A marketplace whose plugins get new versions from a repository: the files change there, and the next synchronization stores the version. Someone who manages the marketplace can start a synchronization in claude.ai, but the API has no way to start one. Paths such as `Read.md` and `read.md` in one repository can make the content scan end with `scan_invalid_archive`.